# Deciding Whether a Zoom App Needs PKCE

The partner-built Zoom plugin in Anthropic's GitHub repository `anthropics/knowledge-work-plugins` carries a concept guide at `skills/oauth/concepts/pkce.md`, inside its OAuth skill. The guide covers PKCE, short for Proof Key for Code Exchange and pronounced "pixy". PKCE is a security extension to OAuth 2.0 for public clients, meaning apps that have no secure place to store a client secret.

The decision rests on one question: can the client keep a secret?

**If the OAuth logic runs server-side,** the client is confidential. Backend servers and traditional web apps belong here. They can store secrets, and the guide lists PKCE as optional for them.

**If the OAuth logic runs client-side,** the client is public. Mobile apps, single-page apps (SPAs) and desktop apps belong here. They cannot store secrets, and the guide lists PKCE as required.

A developer with a public client may be tempted to ship the client secret inside the app anyway. The Zoom plugin's guide marks that pattern as insecure with this example:

```javascript
const CLIENT_SECRET = "abc123"; // Anyone can decompile/inspect and find this!
```

Because anyone can decompile or inspect mobile or SPA code, an attacker can pull the secret out of the app, intercept the authorization code, and then trade that code for tokens using the stolen secret.

PKCE addresses this case directly. According to the guide, it prevents authorization code interception attacks without requiring a client secret, which is the reason it suits clients that cannot protect one.